**Which environment variable holds a Bedrock bearer token?**

*I was handed a bearer token for Amazon Bedrock instead of AWS keys. Where do I put it so the Anthropic SDK finds it?*

Put it in `AWS_BEARER_TOKEN_BEDROCK`. When the Anthropic SDK resolves credentials from the environment, it reads that variable.

```bash
export AWS_BEARER_TOKEN_BEDROCK="your-bearer-token"
```

If you'd rather be explicit, give the token straight to the SDK client. In Python, for instance, the client for calling Claude on Bedrock's `bedrock-runtime` endpoint takes it as `api_key`:

```python
from anthropic import AnthropicBedrock

client = AnthropicBedrock(api_key="your-bearer-token", aws_region="us-west-2")
```

Either route uses the bearer token as a replacement for AWS credentials. The environment variable keeps the token out of the constructor call, while the direct argument sets it in code.